Gabriel feels that Claude Code stops for approval often on one repository, but he cannot say which actions cause it. He tried keeping a tally on paper and gave up after an hour.

A hook on the `PermissionRequest` event can keep the tally. Hooks are shell commands, HTTP endpoints, MCP tool calls, LLM prompts or subagents that Claude Code runs automatically at specific lifecycle points. `PermissionRequest` fires when a tool call needs a permission decision, which is the moment Gabriel wants to count. `PreToolUse` is a different trigger that fires before a tool call executes.

He registers a command hook on `PermissionRequest`. Claude Code sends JSON context about the event to his script on stdin, and the script writes it to a file. Returning a decision from a handler is optional, so his script can simply record the input and exit.